**A support agent that can't open a link from its own lookup**

A bike-parts retailer runs a support agent on Claude Managed Agents (beta, header `managed-agents-2026-04-01`) with async tools. The developer wrote a custom tool that looks up an order and returns a link to the manufacturer's fitting guide. She assumes the agent can then read that page, and she is about to build the next step of the flow around it.

Web fetch is the feature for reading the page, and it is supported in sessions with async tools. One rule affects her design: a URL inside a custom tool's result might not count as a URL that appeared in the session. Returning the link from her tool is therefore not a dependable way to make it fetchable. When the agent must read the guide, her application should confirm that the URL is one it expects and then send it in a `user.message`.